An automated agent in a fitness-coaching app decides whether to show gyms a "reconnect your Claude account" banner. Its logic treats any response other than the expected one as disconnected, so an empty or unfamiliar value triggers the banner.

The agent relies on the Linked billing status check, `GET /v1/user_profiles/{id}`, in Claude Platform OAuth (beta), where endpoints, parameters, and behavior can change. Two rules cover values that the code can't interpret. A `connection_status` of `null`, or one whose `type` the code doesn't recognize, should be treated as unknown. A `last_revoked_reason.type` that the code doesn't recognize should be handled as `other`.

The developer adds an unknown state alongside linked and unlinked, and sends both the `null` case and unfamiliar `type` values there. In the branch that explains why a connection ended, the default case maps any unrecognized reason to `other`.